**Two spellings of a trailing wildcard**

Claude Code accepts two ways of ending a Bash permission rule with a wildcard, one using a space and one using a colon. `Bash(ls *)` and `Bash(ls:*)` cover identical commands. The colon spelling has a restriction on position. If `Bash(git:* push)` fails to match your git commands, it is because a colon in the middle of a pattern is read as a literal character. The special meaning belongs only to the `:*` suffix, at the very end of the pattern.